**Briefing for a Project Lead: Is a One-Day Prototype Feasible?**

You asked whether the team can demonstrate Claude Opus 5.6 from our Google Cloud account without much engineering. The code is short, and the conditions to check sit on the project.

*Who runs the service?* Google does. Claude Models on Google Cloud (Google managed) belongs to Google Cloud's Agent Platform and is one of two offerings for Claude on Google Cloud. We need a project that is able to use Agent Platform.

*What could block this particular model?* Every Claude Opus 5.6 request depends on the project having data sharing turned on, or having zero data retention approved for that model. A project with neither receives a 403 error, so settle this before anyone schedules the demonstration.

*How much code is it?* In Python, after `pip install -U "anthropic[vertex]"`, a request to the global endpoint is this:

```python
from anthropic import AnthropicVertex

project_id = "MY_PROJECT_ID"
region = "global"
client = AnthropicVertex(project_id=project_id, region=region)

message = client.messages.create(
    model="claude-opus-5-6",
    max_tokens=1024,
    messages=[{"role": "user", "content": "Hey Claude!"}],
)
print(message)
```

*Does this tie us to Python?* No. Anthropic's client SDK supports the offering in seven other languages: TypeScript, C#, Go, Java, PHP, Ruby and Rust. Plain cURL requests are possible as well.

*Is any tool ruled out?* One is. The `ant` CLI doesn't work with Claude Models on Google Cloud (Google managed), so anyone who planned to run the demonstration with it should use the Python script above, another SDK language or cURL.